**Hash problems in bootstrap skills for Claude for Microsoft 365**

An entry in a bootstrap endpoint's `skills` array can carry a `sha256`, the SHA-256 of the skill file written as 64 hexadecimal characters. Two things can go wrong with it in the Claude for Microsoft 365 add-in. A value in any other format is logged as `sha256_malformed`. A hash that disagrees with the file, meaning the downloaded file or the decoded bytes of inline `content`, is logged as `sha256_mismatch`. Both show up as the `reason` in the `Bootstrap skill failed to load` warning record that the organization's OpenTelemetry collector receives.